Halfway through a Claude Code cloud session, Owen finds that `curl` can't reach a vendor's download site. He allows the site in his environment's network settings, retries immediately, and sees the same failure. Does he have to abandon the session?

Not yet. When the network access of an Anthropic-hosted cloud environment changes, sessions that are already open pick up the new setting within about a minute. This holds for requests that commands like `curl` send through the agent proxy. Owen should wait roughly that long and try again. If the request remains blocked afterward, starting a new session is the next move.

One limit applies in the other direction. Requests to some package registries, including npm and PyPI, and to some content delivery networks bypass the agent proxy, so an open session might keep reaching such a host after its access is removed.